**Path rules for `command` in `claude_desktop_config.json`**

The `command` value for a compiled Model Context Protocol (MCP) server in Claude for Desktop's `claude_desktop_config.json` must be an absolute path. Running `pwd` on macOS or Linux, or `cd` in Windows Command Prompt, from the project directory provides it. Windows adds two requirements: the JSON path uses double backslashes (`\\`) or forward slashes (`/`), and the file name includes the `.exe` extension.

```json
{
  "mcpServers": {
    "weather": {
      "command": "C:\\ABSOLUTE\\PATH\\TO\\PARENT\\FOLDER\\weather\\target\\release\\weather.exe"
    }
  }
}
```